**Supporting resource files and `setup.sh` in the daily-brief quickstart**

`environment.yaml`, `memory_store_*.yaml` and `vault.yaml` sit in `agents/daily-brief/` of the daily-brief Claude Managed Agents quickstart (anthropics/claude-quickstarts). The first is the sandbox's network allowlist. The memory store files define the user's preferences, read-only to the agent, and the agent's state. `vault.yaml` defines only the container for the Slack and GitHub credentials. `agents/setup.sh` applies all the resource files, adds the credentials and attaches the vault. The CLI command `ant apply` writes the resource IDs to `claude-lock.json`, which this quickstart git-ignores.